`input_required` is the task status that a receiver MUST set when it sends a request associated with a task, such as elicitation or sampling, under Model Context Protocol (MCP) proposal SEP-1686 (Tasks, created 2025-10-20). The receiver is the party executing the task, and a task tracks the state of a wrapped request. That outgoing request MUST also include metadata linking it to the task:

```json
"_meta": {
  "modelcontextprotocol.io/related-task": {
    "taskId": "786512e2-9e0d-44bd-8f29-789f320fe840"
  }
}
```

SEP-1686 is preserved as a historical record of the experimental tasks feature in the `2025-11-25` specification.